To keep the home screen of Anthropic's desk pet for Claude from looping one clip forever, list several GIFs for the idle state:

```json
"idle": ["idle_0.gif", "idle_1.gif", "idle_2.gif"]
```

Whenever a loop ends, the device moves on to the next GIF in the array, which produces an idle activity carousel. A state that needs only one clip takes a plain filename, as in `"busy": "busy.gif"`. Both forms are valid state values in the `manifest.json` of a claude-desktop-buddy character pack.